**Our chat UI trims trailing newlines before saving. Did that corrupt the history for thinking replay?**

No. Under preserved thinking, the Claude API verifies that the conversation before a replayed `thinking` block hasn't been edited, and that prefix check disregards whitespace at the start or end of a text block. A message sent as `"Ship it\n"` and replayed as `"Ship it"` passes. Text blocks made up only of whitespace are disregarded too.

The allowance names leading whitespace, trailing whitespace and whitespace-only blocks. It doesn't extend to spacing inside the text, so check that your save step only trims the edges and doesn't also collapse double spaces or rewrap paragraphs.